Claude for Excel, the add-in that brings Claude into Microsoft Excel, respects sensitivity label blocking on Enterprise plans. An organization can block Microsoft Purview sensitivity labels in Claude. Once blocking is on, the add-in does not work with a workbook that carries a blocked label, and it does not upload an attached file that carries one. A workbook whose label Claude cannot read is refused as well.